"Which Anthropic domain serves the logo?" asks a developer of a recipe-sharing site, who has an image tag half written for a new login option and the site's Content Security Policy, its allowlist of what pages may load, open for editing.

No domain is involved. The HTML of the Claude button for Claude Platform OAuth is one `<a class="claude-button">` element, placed where the button should appear. The logo is inline SVG inside that element, so the button needs no Anthropic host in the policy. The path data is shortened here:

```html
<a class="claude-button" href="/auth/claude">
  <svg xmlns="http://www.w3.org/2000/svg" viewBox="0 0 24 24" width="20" height="20" aria-hidden="true">
    <path fill="#D97757" d="..."/>
  </svg>
  Sign in with Claude
</a>
```

One exception concerns forms: if the button submits a form and the policy has a `form-action` directive, add `https://auth.claude.com` to it. Claude Platform OAuth is beta software that can change and might not be production-ready.